OpenAI's Apps SDK, launched in November 2025, enables developers to build rich, interactive applications inside ChatGPT, with the Model Context Protocol as its backbone. SEP-1865, the proposal for the MCP Apps extension created on 2025-11-21, cited the Apps SDK as further validation of the demand for rich UI experiences within conversational AI interfaces.